# Troubleshooting: A Detail From the Middle of a Pasted Document Is Missed

**Symptom.** You paste a 20-page report into a prompt for Claude and ask a question. Points from the opening and closing pages are handled well, but the answer overlooks something stated on page 11.

**Likely cause.** Position affects what a large language model picks up. With a 20-page document, content on page 11 is more likely to be missed than content on page 1 or page 20. The reason is structural and not a random glitch: transformer attention patterns naturally favor the two edges of the context window, the full span of material that the model is working from. The under-weighted middle is called the *attention dead zone*.

**Where else it appears.** Pasted documents are one case among several. Information in the middle also gets lost in long conversations and in any context window that has been filled to the brim.

**A fix that can backfire.** A tempting response is to paste in two more reports as background. Each addition pushes other material further toward the middle, so more of what matters can end up in the dead zone. For that reason, "just give it more context" is not always the answer.

**What to do instead.** The remedy is smarter structure, not greater volume.

1. Move your most important instructions to the beginning and the end of the context.
2. Stop assuming that everything between those two points receives equal weight.
3. Reconsider what needs to be there at all. If the question concerns only page 11 and its neighbors, the other pages may be candidates to leave out.